The maker of a board-game rules helper has no automated check on its answers. She wants to cut her Claude API bill and proposes reading five replies from a smaller model, then switching if they look fine.

A spot-check like that cannot clear this change. Model choice, effort and budgets are tradeoff levers: they exchange cost for intelligence, and they need eval evidence before being applied. With no outcome check, or on a code path that no eval covers, they stay unapplied proposals.

Free wins are treated differently, since they lower spend without lowering output quality. She can apply prompt caching or input trimming now, measure on cost only, and state that in her write-up. Her before/after reading of a handful of real answers can gate those changes. To unlock the smaller model, she needs a minimal eval of about 20-30 frozen real requests.